If neither members nor Claude should use the browser inside the Claude Desktop app, a Team or Enterprise owner can turn it off at claude.ai/admin-settings/capabilities, the Organization settings > Capabilities page. This is the Claude Cowork built-in browser, and switching it off blocks both: users can't open it and Claude can't use it. It starts on for these plans, apart from organizations that have enabled HIPAA.